During a fundraise, a user may want to share a pitch deck and other fundraising materials, follow how investors engage, work out which investors are interested, and then prepare follow-ups personalized to them. Each of these steps is supported in Claude for Dropbox DocSend users through a Claude marketplace listing called the DocSend connector.